**I clicked "Export data" in Claude's privacy settings and expected a file to start downloading. Nothing did. Is it broken?**

Probably not. Clicking that button in Settings > Privacy only requests the export, and Claude delivers it by email. There may be a small delay while the export is generated. When processing finishes, a download link goes to the email address associated with your Claude account, so check that inbox.

You must be signed in to that account to download your data with the link. If you use more than one Claude account, confirm that you're signed in to the one you exported from before opening it.